Sometimes a site in the Claude Desktop built-in browser asks for a login and Claude offers no protected way to enter it. The right response is to sign in on the website itself and to keep the password out of the chat entirely. The missing feature is the secure sign-in form, and it can be absent for several reasons: it needs Claude Desktop running on macOS or Windows, some sites don't have it, and some organizations don't have it.